Amara maintains an inventory service and wants Claude to call it from Slack without a long-lived key. Her company runs no OAuth 2.0 server that issues tokens, but her service can check a token on each incoming call.

Claude Tag's federated agent access has an option for this: connecting a gateway. With a gateway, the organization's own service verifies Claude's identity token on every request. It is the alternative to connecting an authorization server, in which Claude presents that short-lived identity token to an OAuth 2.0 server the organization runs, receives an access token, and calls the APIs with it. The server route suits teams that already run such a server. Amara doesn't, so the gateway fits. Either choice takes one of the organization's 5 registered gateway places, since token endpoints count toward that limit.